**Reviewer's Checklist for a Claude Code Migration Kit Feasibility Report**

Use this list to compare a report against what `prompts/00-feasibility.md`, the first prompt in Anthropic's repository anthropics/code-migration-kit-with-claude-code, asks for.

**Opening**
- The six steps defined in the kit's README are restated in one line each.
- Past that index, the README is cited only to name the step being applied. It serves as rubric and never as evidence about the repository.
- No case-study number from the README is presented as an estimate for this migration.
- None of the kit's other prompts has been run.

**Three calls**
- The report decides whether the migration is structure-preserving or a redesign, what verification costs, and whether the tests survive.
- Each decision closes with one committed line naming the files that forced it. The prompt's standard is that "a call without file paths is no call."

**Six steps applied to this repository**
- Every step says what it concretely means here and names the kit prompt that runs it.
- Blanks in those prompts hold the repository's own paths and units of work.
- A step needing analysis beyond read-only access is answered with the filled-in prompt, not a guess.
- Each cost reads as units of work × per-unit estimate, or as the word unknown.

**Model plan, tiered by blast radius**
- Rulebook authorship and amendments go to the largest available model, because the work is done once and any error replicates into every translated file.
- Skeptic reviewers get the largest or the mid tier according to gap complexity.
- High-volume translation implementers get the mid or small tier.
- Fixers get the mid tier, the compiler being the real referee.